# FAQ: "I didn't ask Claude to think, so why did it?"

These questions come from developers who find `thinking` blocks in Claude Messages API responses without having requested them.

**My request to Claude Opus 5.6 has no `thinking` parameter. Can I stop the thinking?**
No. Adaptive thinking, the mode in which Claude determines when and how much to think, is always on for Claude Opus 5.6 (`claude-opus-5-6`).

**Which other models have no off switch?**
Eight more: Claude Opus 5.5 (`claude-opus-5-5`), Claude Sonnet 5.6 (`claude-sonnet-5-6`), Claude Fable 5.2 (`claude-fable-5-2`), Claude Fable 5.1 (`claude-fable-5-1`), Claude Fable 5 (`claude-fable-5`), Claude Mythos 5.2 (`claude-mythos-5-2`), Claude Mythos 5.1 (`claude-mythos-5-1`) and Claude Mythos 5 (`claude-mythos-5`).

**Where does `disabled` work among the models that think by default?**
Claude Sonnet 5 (`claude-sonnet-5`), Claude Opus 5 (`claude-opus-5`) and Claude Haiku 5.5 (`claude-haiku-5-5`) all use adaptive thinking when the parameter is left out, and `thinking: {"type": "disabled"}` turns it off. With Claude Opus 5 and Claude Haiku 5.5, send it at `high` effort or below. Effort is the level set in `output_config`, as in `output_config: {"effort": "medium"}`.

**It worked on Claude Sonnet 5. Why does Claude Sonnet 5.5 return a 400 error?**
Claude Sonnet 5.5 (`claude-sonnet-5-5`) also thinks adaptively by default, but it doesn't accept the `disabled` type. What it lets you turn off is up-front thinking, meaning the thinking that comes ahead of the response. Send the `between_tools` type at `high` effort or below:

```json
{
  "model": "claude-sonnet-5-5",
  "thinking": {"type": "between_tools"},
  "output_config": {"effort": "medium"}
}
```

**Can I add `display` or `budget_tokens` next to `between_tools`?**
No. The `between_tools` type takes no other field.